**PyJWT for Claude Code session tokens (Python)**

PyJWT verifies the JWT that each session receives in a Claude Code self-hosted environment, which is in public beta for Team and Enterprise plans. `PyJWKClient` points at Anthropic's JWKS endpoint, `get_signing_key_from_jwt` returns the matching key, and `jwt.decode` validates the token with issuer `ccr` and your `ccpool_...` environment ID as audience. The `sk-ant-cc-` prefix check and the `ccr:role` check stay in your code. Sessions behind a self-hosted Agent Proxy get, by default, a token that your services can't verify.

```python
import jwt
from jwt import PyJWKClient

PREFIX = "sk-ant-cc-"
EXPECTED_POOL_ID = "ccpool_..."
jwks = PyJWKClient("https://api.anthropic.com/v1/code/.well-known/jwks.json")


def verify_session_token(raw: str) -> dict:
    if not raw.startswith(PREFIX):
        raise ValueError("not a self-hosted runner session token")
    token = raw.removeprefix(PREFIX)

    signing_key = jwks.get_signing_key_from_jwt(token)
    payload = jwt.decode(
        token,
        signing_key.key,
        algorithms=["ES256", "ES384", "ES512"],
        issuer="ccr",
        audience=EXPECTED_POOL_ID,
    )

    if payload.get("ccr:role") != "session_worker":
        raise ValueError("token is not a session_worker token")
    return payload
```